Screening scores for new binder designs need something to be compared with. One prompt handles this by asking Claude to pick a binding site, explain the choice, and put the reference panel of control sequences through the very screen meant for candidates before any candidate goes through it, saving the values in `controls/reference-points.md`. That prompt is the design brief of Anthropic's Binder Gauntlet skill, which runs for roughly an hour of session time on a single local GPU. First-time users are told not to edit it; afterwards the target lines, constraints and budget may change while the structure stays.